**`system` and `tools` breakpoints recur in the count**

`cache_control` breakpoints on `system` or `tools` go in the create request of a message thread, a Claude API beta that keeps a conversation on the server. They stay effective on all later turns. They are also charged again on every continue request against the limit of 4 breakpoints for a request with `thread`. Breakpoints sitting on earlier stored messages are not charged. A request that goes one over receives a 400 error with the code `thread_unsupported_request`.